A project's `package.json`, its language files and its directory structure together indicate what type of project it is. These are the three things that one claude.com marketplace plugin inspects in order to match its Claude Code automation suggestions to the project's specific tech stack. That plugin is Claude Code Setup: detection of the project type comes first, and the targeted recommendations follow from it.